A data analyst at a logistics firm works in Jupyter notebooks, and her company's projects all live in Google Cloud. She wants to send questions to Claude from a notebook cell using that Google Cloud setup, and she isn't sure which Python package gets her there.

The package is the Anthropic Python SDK, installed with its `[vertex]` extra. The extra brings in the components that connect to Vertex AI, Google Cloud's platform through which Claude can be called. The Claude Academy course "Claude with Google Cloud's Vertex AI" installs it from a notebook with a magic command:

```bash
%pip install "anthropic[vertex]<1"
```

The `<1` part holds the SDK below version 1. The course keeps that version throughout, because newer versions reject settings that its later lessons teach, such as temperature and prefilled assistant messages.